The math-olympiad skill's "Construction Patterns" file (anthropics/claude-plugins-official) gives a cue for when to distrust a symmetric placement. The cue is a problem that asks to maximize the size of something, for example tiles, intervals or independent sets, subject to a one-per-row/one-per-column constraint. In that setting, the file says, the symmetric placement turns the forbidden region into a contiguous band and leaves only thin slivers, whereas spreading the forbidden positions leaves fat windows.